Priya owns a small physiotherapy clinic. With roughly four months of cash left at her current spending, she wants a plain signal of whether that is comfortable or worrying.

The business-pulse skill in Anthropic's Small Business plugin answers this with its cash runway threshold, meaning how many months the business's cash will last. The defaults in its thresholds file are:

- Green: 6 months or more
- Yellow: 3–6 months
- Red: under 3 months

Four months puts Priya's clinic at yellow. If her runway fell below three months, it would turn red.

The green line of six months is marked `# TODO: confirm with owner`, so the first pulse should carry a note asking her to confirm it. These are small-business defaults, and Priya can edit them to match her own targets and plan.